The traceability file format in SEP-2484, a Model Context Protocol (MCP) proposal created 2026-03-27, has three top-level keys: `sep` for the SEP number, `spec_url`, and a `requirements` list. A tested requirement carries `check` and `text`. An untested one carries `text` and an `excluded` reason, with an optional `issue` link.

```yaml
sep: 1234
spec_url: https://modelcontextprotocol.io/specification/draft/section#anchor
requirements:
  - check: sep-1234-foo-present
    text: "MUST include `foo` in the response"
  - text: "MUST retry on 503"
    excluded: "Requires fault injection; not currently supported by framework"
    issue: https://github.com/modelcontextprotocol/conformance/issues/N
```